Gold outputs are the expected answers in an eval set, and reference-match scoring grades a response by how well it matches them. In an eval for a Claude application, gold derived from one of the models being compared makes this scoring reward imitation of that model. The incumbent model in a migration is the main case. The `/claude-api build-eval` workflow flags the problem and prefers a rubric or a pairwise judge, or has a person verify a sample of the gold first.